Tomasz runs IT for an architecture studio whose Windows workstations are shared between shifts. The studio doesn't use Intune; it pushes software with a different distribution tool that can run scripts. He needs one command that makes Claude available to everyone who signs in to a workstation.

The studio is rolling out Claude Desktop on third-party (3P), the Claude Desktop app configured for third-party inference. With a software-distribution tool other than Intune, he provisions the `.msix` package with this PowerShell command, replacing the placeholder with the package's location:

```powershell
Add-AppxProvisionedPackage -Online -PackagePath <path to .msix> -SkipLicense
```

The command must run from the system account or from an elevated PowerShell session, because installing the `.msix` package takes administrator rights. Users, including those with standard accounts, get the app the next time they sign in to Windows.